**Troubleshooting: Project Status Trackers in Claude.ai**

**Claude isn't drawing on Gmail, Slack, Google Drive or Google Calendar.**
Setup has two parts, and both need checking. Each tool must be connected to Claude, and it must also be toggled on in the chat bar settings. Once both are done, email threads, Slack conversations, Drive file updates and calendar events are available to Claude for the report.

**The tracker covers only the messages that were pasted into the chat.**
Pasted text is a set of snippets. Enable connectors and integrations, which give Claude direct access to your tools as live data sources, so that it can search them itself.

**A progress figure doesn't match what someone posted in Slack.**
The difference may be deliberate. Claude reconciles updates from different sources into a single view and may adjust a number when those sources conflict. In the Claude Academy example for a project called Hermes, Sarah described her task as "80% done" in Slack, but her 1-on-1 notes mentioned complexity. Claude entered 45% in the tracker and reported the change among the key insights in its reply. Read that reply to see which adjustments Claude describes and why.

**The spreadsheet looks generic.**
Claude can opt for default fonts, colors and styles. A distinctive result comes from asking for particular changes, because specificity drives better design. Two requests of this kind:

```
Choose a color scheme that's unique and aesthetically beautiful—avoid standard blues and grays
```

```
Select typography that feels modern and confident, not generic corporate.
```